**Open Verification Portal** is a control on the Claude Console's Grants or Programs page. Use it to reach the portal, where cloud accounts are linked, if you sign in to the Console through AWS or Google Cloud. Companies that have no Anthropic organization at all can create a free account in the portal, selecting **Company or organization**.